Instead of a tidy clickable link, Samira's bar at the bottom of Claude Code shows raw characters such as `\e]8;;`. She maintains an open-source library and wrote the Bash script herself, printing the link with `echo -e`.

Those characters are the start of an OSC 8 hyperlink, the escape sequence that makes text clickable, appearing as literal text. When escape sequences show up this way in a Claude Code status line, `printf '%b'` gives more reliable escape handling than `echo -e`. With the text and its escape sequences held in a variable named `line`, Samira changes the print statement:

```bash
# before
echo -e "$line"

# after
printf '%b' "$line"
```

The link also needs a terminal that supports OSC 8 hyperlinks, such as iTerm2, Kitty or WezTerm. Terminal.app does not support clickable links.